**Claude Design usage limits**

Claude Design shares its usage limits with the rest of a user's work with Claude, and that includes Claude Code. Anthropic announced the sharing as a change in the article "Claude Design now stays on brand for daily work." The company said that most people would get much more headroom to create as a result, and that those who hit limits would do so less often.